**Q: I've got several subagents to collapse and I'm reading the single-agent-loop-kit support-desk example for guidance. How does its plan sequence the changes and number the variants?**

The worklist in the as-tool plan of `anthropics/single-agent-loop-kit` puts merges first (joining subagents into one), then folds (turning a subagent into a skill plus tools), then as-tool changes (calling a subagent as a tool). Inside each group the highest traffic comes first, and each change gets one line. A variant, the named version scored on the eval, is compared with the last variant that was kept. One that gets reverted keeps its number and is skipped. Numbers are given out in the order the changes are actually made, so they are filled in as each change starts.